**Q: Total beginner here. What actually is a "skill" for Claude Code, physically? A script? A setting?**

In Agent Skills, a skill is a folder, and inside it sits a file named SKILL.md. That file has two parts. The frontmatter, the block between the `---` lines at the top, says when the skill triggers. The body below it says what to do. A shortened example looks like this:

```markdown
---
name: secure-api-review
description: Apply the API security standard. Use whenever creating or
  modifying an external-facing endpoint, reviewing API code, or
  generating an OpenAPI spec.
---
# Secure API review
When you create or change an API endpoint:
1. Authentication: every endpoint requires the gateway JWT;
   no anonymous routes outside /health.
```

Here the `description` carries the trigger conditions, and the numbered rule is an instruction for Claude to follow.